**Q: If I set `budget` on a scheduled `anthropic_beta_deployment`, that caps the total spend across all its runs, correct?**

No. In the Anthropic Terraform provider, the optional `budget` argument of `anthropic_beta_deployment` applies per session, not across runs. It is an enforced spend ceiling that is copied onto each session created from the deployment at session-creation time, so every new session receives its own cap and nothing in `budget` limits the combined total. Watch the unit as well: a Managed Agents budget's amount is in cents, so "500" is $5. If you omit `budget`, sessions have no spend cap of their own. Setting it also requires the deployment agent's model to have a public list price.